A developer running desktop automation on Amazon Bedrock can use Claude Opus 5.5, Claude Sonnet 5.5, Claude Haiku 5.5, Claude Fable 5.2 or Claude Mythos 5.2 with an earlier version of the computer use tool. On Bedrock, these five models join the ones that the version supports generally, such as Claude Opus 5 and Claude Sonnet 5. The version in question is `computer_20251124`, which is in beta and needs `computer-use-2025-11-24` on every request.